**Q: What did customers say about using Claude for non-coding work when Anthropic announced Sheets, Whiteboards and Interactive Connectors?**

Several were quoted. Accenture said, "Claude is helping us transform the way our legal teams work." Datadog said Claude has extended from coding to knowledge work, and that its product managers use Claude to move much faster from an idea to a feature brief, a PRD (product requirements document) and a testable prototype. Another customer described its FP&A (financial planning and analysis) team, which used to spend about 10 hours every forecast cycle on slides, commentary and validation. That customer said it automated the assembly work in Claude and brought it down to under 30 minutes.